**Q: I assumed I should write an overview paragraph right under the "Study Intervention" heading in the NIH/FDA protocol template from Anthropic's Clinical Trial Protocol skill. Right?**

That assumption is mistaken. Under both Section 6, "Study Intervention," and Section 6.1, "Study Intervention(s) Administration," the template instructs: "No text is to be entered in this section; rather it should be included under the relevant subheadings below." Leave those two headings without body text and write under their subheadings, such as 6.1.1, "Study Intervention Description." Taken together, the subsections of Section 6 describe the study intervention being tested for safety and effectiveness in the clinical trial, along with any control product used in it.